`*url.Error` wrapping a `*net.OpError` is an example of a transport-level error that `client.Messages.New` can return in the Claude API Go SDK. Such an error is not an `*anthropic.Error`, the type used for non-2xx API responses. `errors.As(err, &apierr)` returns false for it, so the handler needs a separate `else` branch.

```go
var apierr *anthropic.Error
if errors.As(err, &apierr) {
    // API error: switch on apierr.StatusCode
} else {
    // transport-level error (*url.Error wrapping *net.OpError, etc.)
}
```